**Q: Where is the regulatory-legal gap tracker stored, and what's in an entry?**

The gap-surfacer skill of the regulatory-legal plugin in Anthropic's claude-for-legal repository keeps it at `~/.claude/plugins/config/claude-for-legal/regulatory-legal/gap-tracker.yaml`. Each entry under `gaps` has thirteen fields:

```yaml
gaps:
  - id: GAP-001
    requirement: "[what the reg requires]"
    regulation: "[name + cite]"
    policy_affected: "[name or 'new policy needed']"
    gap_type: "partial"
    owner: "[name from policy index]"
    owner_slack: "[Slack user ID or handle, if known]"
    opened: 2026-03-01
    due: 2026-06-01
    status_verified: true
    status: "open"
    notified: false
    resolution: ""
```

Two fields change at set moments. `notified` becomes `true` after the assignment notification is sent, and `resolution` is filled in when the gap closes. `status_verified` is `false` when the upstream policy-diff skill could not confirm that the rule is in force.